`anthropic_beta_organization_webhook`, in the Anthropic Terraform provider, has two required arguments. `enabled_events` is a Set of String that names the event types to deliver to the endpoint, and it must list at least one. `url` is a String, marked Sensitive, that holds the HTTPS URL deliveries are sent to.

```terraform
resource "anthropic_beta_organization_webhook" "example_beta_organization_webhook" {
  enabled_events = [
    "user_profile.enforcement_action_opened",
  ]
  url = "https://example.com/anthropic-webhooks"
}
```